The bash tool in the Claude API is commonly used for file operations. Claude names a command in a `tool_use` block, and the application runs it and returns the output. Three typical examples:

```bash
wc -l *.csv && ls -lh *.csv
find . -name "*.py" | xargs grep "pattern"
tar -czf backup.tar.gz ./data
```

In order, these process data by counting lines and listing CSV files, search Python files for a pattern, and create a backup archive of the `./data` directory.